**Q: What does the output of `/apollo:enrich-lead` look like?**

The Apollo plugin's enrich-lead skill tells Claude to format a contact card exactly like this template:

```
**[Full Name]** | [Title]
[Company Name] · [Industry] · [Employee Count] employees

| Field | Detail |
|---|---|
| Email (work) | ... |
| Email (personal) | ... (if revealed) |
| Phone (direct) | ... |
| Phone (mobile) | ... |
| Phone (corporate) | ... |
| Location | City, State, Country |
| LinkedIn | URL |
| Company Domain | ... |
| Company Revenue | Range |
| Company Funding | Total raised |
| Company HQ | Location |
```

The card opens with the full name in bold and the title, followed by a line giving company name, industry and employee count. A two-column Field/Detail table holds the rest. Personal email appears if revealed, revenue is a range, and funding is the total raised.